**Q: First time hosting Agent Battle. Where should I deploy the server, and how do I know it came up properly?**

Pre-event setup for Agent Battle, Anthropic's Minecraft workshop on Claude Managed Agents, takes about 30 minutes and is done once. It begins with deploying the event server by following `event/README.md`. The host runbook recommends Fly.io for its stable URL, restart button and Tokyo region, and lists Cloud Run or any Docker host as alternatives.

Deploying gives you two values. `EVENT_URL` is the server's address, for example `https://agent-battle-tokyo.fly.dev`. `ADMIN_KEY` is the key you chose during the deploy, and it must be kept private. As a sanity check, open `EVENT_URL/admin`, sign in with the admin key and confirm that the status cards load.